A platform engineer who spent years in the Kubernetes community starts contributing to the Model Context Protocol (MCP). The way people move up in MCP feels familiar to him, and he is tempted to rely on the rules he remembers.

The resemblance is deliberate. The MCP contributor ladder, defined in SEP-2148 (created 2026-01-15, status Final), is modeled on Kubernetes community membership structures. A contributor ladder is a defined set of roles, responsibilities and advancement criteria, and MCP's runs from first-time contributor through Core Maintainer.

It is not a straight copy, though: the model was adapted for MCP's needs and stage of development. His Kubernetes background helps him recognize the general shape, but the criteria that count are MCP's own, such as six or more months as a Member before a Maintainer nomination.